**Linked platforms as the first billing check**

Linked platforms is the Claude Console page at https://platform.claude.com/keys/linked-platforms where a customer's organization sees your app's spend this month against the cap. For Linked billing, a beta feature of Claude Platform OAuth, it gives the earliest evidence of who paid, updating within about a minute. You need that evidence because a billed Claude API request that succeeds returns a normal response with no payer in it. Viewing the page takes membership in the customer's organization with the Admin or Billing role.